**`modelSettings` in Claude Code settings**

`modelSettings` is a Claude Code key that holds per-model entries. Claude Code resolves it one model at a time, together with the `effortLevel` key. This differs from ordinary list keys such as `permissions.allow`, which Claude Code combines when several settings files define them. `modelSettings` is one of four keys with their own rules, alongside `fallbackModel`, `modelPicker`, and `availableModels`.